To get validated vulnerability findings for code kept on GitHub, a team connects its repository and has it scanned with Claude Mythos 5.1. The results carry confidence ratings and suggested patches. For the fixing step, the team opens them in Claude Code on the web, where the work uses whichever models its account has available. This is the workflow of Anthropic's Claude Security.